**Default value of Claude's Mobile app restriction setting**

Mobile app restriction, the setting that Owners on Claude Team and Enterprise plans use to control access to their organization from the Claude mobile apps, starts at No restriction. One group of organizations is an exception. Those that enable HIPAA for the first time starting December 2 begin at Block all mobile apps instead.